**My write-ups usually go "I tried this, then I noticed that." I assumed the math-olympiad skill would keep that story, since it shows where the idea came from. Is that right?**

No, it treats that narration as a flaw. The presentation guide of Anthropic's math-olympiad skill, `presentation_prompts.md`, calls it "discovery-order exposition" and gives the example "First I tried X, which led me to notice Y…". The presentation agent, which rewrites a proof once it has been verified, is told to state Y directly. The guide's reason is blunt: "the reader doesn't care." A paragraph recounting the attempt at X therefore shrinks to the statement of Y itself.